**Matching a confirmation to the tool call that needs it**

A tool call in a Managed Agents session is waiting for an answer when its `agent.tool_use`, `agent.mcp_tool_use` or `agent.custom_tool_use` event shows an `evaluated_permission` of `ask`. The id to answer is on that event itself. A `session.status_idle` event may name the id too, under `stop_reason.event_ids`, yet it might arrive long afterward or not arrive at all. In the Claude API's beta Managed Agents sessions, the id goes into the `tool_use_id` field of the `user.tool_confirmation` event that allows or denies the call.